Lettering files for a webcomic were saved as a `.tar` archive from a session's `/workspace` while the studio restored self-hosted Claude Managed Agents. The developer's plan is to extract the archive into her project checkout and look at what changed.

An agent wrote those files, so they count as untrusted. She starts by listing the contents without extracting anything and confirms that the expected files are there:

```bash
tar -tf "workspace-$session.tar"
```

Here `$session` is the session's ID. The project checkout is the wrong destination, because the archive should be unpacked in an empty directory. She also must not run `git` in that directory. The rule covers indirect use too, so an editor or a shell prompt that calls `git` has to stay away from the folder. It applies to archives from both Kubernetes and Docker Compose deployments.